**Shouldn't every "too big" failure be a 413?**

*My handler for the Claude Files API treats 413 as "out of room." Our uploads started failing with 400 instead, even for small files.*

The Files API uses different status codes for its two size limits. A 413 means that one file exceeds the 500 MB per-file maximum. When your organization has reached its 1 TB total storage limit, the response is a 400 error, which could explain small uploads failing.

Other problems, such as an invalid file name, also return 400, so read the error message before concluding that storage is full. If the organization is at 1 TB, you can remove files you no longer need with `DELETE /v1/files/{file_id}`; deleted files cannot be recovered.